"Answer right away, no need to deliberate" has been rewritten five times in the system prompt of a crossword hint generator running on Claude Sonnet 5.5. Players still wait, and the logs show about as much reasoning as before.

The reasoning comes from adaptive thinking, where Claude determines for each request whether to think and how much. On Claude Sonnet 5.5, as on Claude Fable 5.2 and Claude Haiku 5.5, a prompt doesn't reliably reduce it. The fix on these three models is to lower the effort level, the calibrated setting that steers how much Claude thinks.

To confirm the effect, the developer runs the same hint requests before and after the change, comparing latency, hint quality, and `thinking_tokens` under `output_tokens_details` in the response's `usage`. Quality deserves a check because less thinking can hurt tasks that need it.